A spreadsheet assistant uses two Claude models and gives each a hand-tuned system prompt and tool list. Neither ever changes, so the developer assumes that earlier reasoning carries over safely. Switches still break it.

Fixed per-model text is not enough for preserved thinking on the Claude API. The prefix check verifies that what preceded a `thinking` block, including `system` and `tools`, is unchanged. When one model that runs this check reads blocks from another model that runs it, as Claude Opus 5.5 does with Claude Sonnet 5.5's blocks, the reader sees those blocks under a different prompt or tool set, and that counts as a prefix break.

For any two models where one checks the other's blocks, send identical `system` and `tools`. Any other model in the route may have its own prompt and tools, as long as they stay unchanged across that model's turns.